Print-quoting agents and order-tracking agents at a 3D-printing service share one Google Kubernetes Engine (GKE) cluster, each installed separately in its own namespace. The developer needs to learn which of those installs still targets the older sandbox API.

With self-hosted Claude Managed Agents, this check is done once per environment. Print the manifest of the sandbox chart's Helm release:

```bash
helm get manifest cma --namespace cma
```

Replace the release name (the first `cma`) and the namespace with that environment's own. In the output, find the `SandboxTemplate` object and read its API version.

The result matters because GKE's automatic upgrades replace the Agent Sandbox add-on's `v1alpha1` API with `v1beta1`. One install showing `v1alpha1` is enough to require a migration. So is `v1alpha1` in the stored versions of the cluster's Agent Sandbox custom resource definitions, which is a separate check.